Samuel's organization has the HIPAA configuration applied, and he is the administrator writing its Claude Code policy. His draft holds two deny rules, and he'd like a more complete model to work from than assembling keys one by one.

A fuller `managed-settings.json` for organizations with the HIPAA configuration applied is in the settings examples repository:

https://github.com/anthropics/claude-code/tree/main/examples/settings

Two files there are relevant: `settings-hipaa.json` and `README-hipaa.md`. The example covers four areas:

* sandboxing
* a network allowlist
* credential protections
* local data retention

Samuel reads both files and uses them as the basis for his own `managed-settings.json`, the policy file that Claude Code applies above user, project, local, and `--settings` values apart from a few security-sensitive exceptions. He then saves it in the system directory on each developer's machine.